Two similar-looking dated strings sit in the notes of a developer building an autonomous coding helper for a ham-radio logging app. She needs the one that identifies the beta her requests belong to, and she has been about to paste in `agent_toolset_20260401`.

That string has a different job. In the Python example for creating an agent with `client.beta.agents.create`, it appears as the `type` of an entry in `tools`. The feature she is using is Claude Managed Agents, Anthropic's beta feature for building autonomous agents, and its beta header is:

```text
managed-agents-2026-04-01
```

The header value starts with `managed-agents`, and its date is written with hyphens between year, month and day. She records `managed-agents-2026-04-01` as the beta header and leaves the underscored name in the tools list.